A developer running an invoice-reconciliation agent on the Claude API keeps a spreadsheet of per-token prices and picks whichever option has the lowest rate. The monthly bill barely moves, and nobody can say whether the invoices are being matched any better or worse.

The spreadsheet measures the wrong unit. Claude API spend is optimized in cost per completed task, not cost per token. For this product, the task is one reconciled invoice, so the useful number is total spend divided by invoices that were finished correctly. That figure reads cost and quality together: a change counts as a saving only if it lowers what each successfully reconciled invoice costs. A token rate alone says nothing about how many turns a job takes or whether the job succeeds, and both of those determine what the developer pays.